An admin who has configured custom data retention for an organization should not assume that it governs what staff do with Claude inside Microsoft Word. Those settings are not passed on to the add-in. Backend deletion there happens within 30 days of when an input was received or an output generated, with exceptions described in Anthropic's article "How long do you store my organization's data?". The add-in in question is Claude for Word.